The versioning strategy for enterprise Agent Skills sets different rules by environment. Development and testing use the latest versions of Skills, which lets a team validate changes before promoting them to production. Production does the opposite and pins each Skill to a specific version. In API requests, leaving out `version` results in the latest version being used.